A site reliability engineer at a travel booking company keeps all infrastructure setup in code. One piece is still missing from his Rust provisioning tool: the place where his Anthropic organization's monitoring data should go. He needs to set it up, read it back, and adjust it later.

The matching resource in the Anthropic Rust SDK is telemetry destinations, at `client.organization().telemetry_destinations()`. He sets one up with `create(TelemetryDestinationCreateParams)`, which sends `POST /v1/organizations/telemetry_destinations`. He reads it back with `retrieve(TelemetryDestinationRetrieveParams)`, which sends `GET /v1/organizations/telemetry_destinations/{destination_id}`. He adjusts it with `update(TelemetryDestinationUpdateParams)`, which sends `POST /v1/organizations/telemetry_destinations/{destination_id}`.

Each of the three calls returns `TelemetryDestination` when awaited, so his tool can log the result of a create, a lookup or an update with the same code.